**Growing an agent's available tools mid-conversation without a cache reset**

How can a Claude API agent pick up extra tools partway through a task and still reuse its cached prefix? Editing tool definitions is costly, because that invalidates the whole prompt cache: tools, system and messages. The alternative is to deliver new definitions through the conversation history instead of the prefix. The tool search tool works this way. Definitions of deferred tools (those using `defer_loading`) stay out of the system-prompt prefix, and each discovered tool arrives as a `tool_reference` block appended inline, so loading on demand leaves the prefix cache intact.